**Q: Am I right that one read scope covers both individual dispositions and disposition sets in Zoom Contact Center?**

You are. The classic OAuth scope `contact_center_disposition:read:admin` is described as "View your contact center disposition information", and its four associated APIs span both objects. Get a disposition and List dispositions return individual dispositions, while Get a disposition set and List disposition sets return the sets. The mapping appears in the classic OAuth scopes reference of the Zoom plugin's oauth skill in anthropics/knowledge-work-plugins. Creating, updating and deleting dispositions and disposition sets are listed there under a different scope, `contact_center_disposition:write:admin`.